A backup restore on a self-hosted Claude Managed Agents server undoes any pauses and archives of scheduled deployments made after the backup. Scheduled deployments run agents at set times, so a restore can set schedules running that had been stopped. Pause the restored schedules first, and start a server only after that is done.